**Annotated listing: one continue call in the Python SDK**

```python
reply = client.beta.messages.create(
    model="claude-opus-5-6",
    max_tokens=1024,
    cache_control={"type": "ephemeral"},
    messages=[{"role": "user", "content": "Which warehouse ships to Lisbon?"}],
    thread={"type": "continue", "previous_message_id": previous_id},
    betas=["message-threads-2026-08-12"],
)
```

This call extends a message thread, a beta feature in which the Claude API keeps the conversation and the client sends only new messages. Three parts of it deserve a note.

**`client`.** The credentials behind it must match those of the create request: same organization, same workspace, same API key, user or service account. A thread started with a workspace key (legacy) has to stay on that key. On Claude Platform on AWS, sign with credentials for the IAM role or IAM user that created the thread. A different sender gets a 404 with `thread_not_found`.

**`cache_control`.** The thread does no caching on your behalf; breakpoints are yours to place, exactly as without a thread. This top-level value goes onto the last cacheable block of `messages`, so the turn reads prior conversation from the cache and writes the new turn. Caching every turn takes a breakpoint on every request, though a request lacking one might still read part of the conversation from the cache. The top-level field is fixed, meaning the create request and all continue requests send the same value, and it occupies one of the 4 breakpoints allowed.

**`previous_id`.** This is the `id` of the latest response. If that response was streamed, the `id` arrived in `message_start`, but this call should wait for `message_stop`. Sent earlier, it can fail with a 404 because the previous response is still generating.